An engineer on a drone-mapping service has vetted two helper agents and wants the coordinating agent to use listed agents only, with nothing defined on the spot. In Claude Managed Agents (beta), that choice lives in the `multiagent` argument passed to `client.beta.agents.create(...)` for the coordinator. In the Python SDK:

```python
multiagent={"type": "multiagent_20261001",
            "subagents": {"type": "enabled",
                          "predefined_agents": [reviewer.id, test_writer.id],
                          "inline_agents": {"type": "disabled"}},
            "workflows": {"type": "enabled",
                          "predefined_agents": [reviewer.id],
                          "inline_agents": {"type": "disabled"}}}
```

The outer `type` is `"multiagent_20261001"`. Beneath it sit two blocks of identical shape. `subagents` covers agents the coordinator spawns in threads, each with its own conversation history. `workflows` covers workflow runs, which suit work with many pieces. To rule out inline agents, each block gets its own `predefined_agents` list and its own `"inline_agents": {"type": "disabled"}`. Here `reviewer` and `test_writer` are agents created earlier.